# Worked example: creating a labeled Skill on Google Cloud

A developer on Google Cloud (Anthropic managed) wants to register a Skill for formatting weekly reports and give it a friendlier label than its frontmatter name. The tool for this is Create Skill, a method in the beta part of the Claude API reference that is invoked as `POST /v1/skills`.

**Preparing the files.** The developer keeps all of the Skill's files in a single top-level directory called `weekly-report`, with `SKILL.md` directly at its root. The endpoint requires both the shared directory and that file.

**Choosing the label.** The frontmatter of `SKILL.md` has the `name` `weekly-report`. Leaving out `display_name` would cause the label to be derived from that name. The developer supplies "Weekly Report Formatter" instead, which fits on one line and is far below the 255-character maximum. Another Skill may already use this label, since labels are not unique.

**Sending the request.** On Google Cloud, `/v1/skills` comes at the end of a longer path that names the project, the `global` location and the workspace. The access token is printed by gcloud from application-default credentials.

```bash
curl https://claude.googleapis.com/v1/projects/$ANTHROPIC_GOOGLE_CLOUD_PROJECT/locations/global/workspaces/$ANTHROPIC_GOOGLE_CLOUD_WORKSPACE_ID/invoke/v1/skills \
    -H 'Content-Type: multipart/form-data' \
    -H 'anthropic-version: 2026-10-21' \
    -H "Authorization: Bearer $(gcloud auth application-default print-access-token)" \
    -F 'files[]=@/path/to/file' \
    -F 'display_name=Weekly Report Formatter'
```

The path `/path/to/file` is a placeholder for the upload. Both `files[]` and `display_name` are form-data body parameters, so each is passed with curl's `-F` flag.